**Q: Why does MCP over HTTP repeat things in headers that are already in the JSON body? Seems redundant.**

The duplication serves whatever sits between client and server. The Model Context Protocol (MCP) Streamable HTTP transport, revision 2026-07-28, mirrors selected JSON-RPC body fields into HTTP headers so that intermediaries can route and inspect requests without parsing the body. Load balancers, gateways and observability tooling are the typical consumers.

For example, `Mcp-Method` mirrors `method`, and `Mcp-Name` mirrors `params.name` or `params.uri`. A call to a weather tool carries these headers:

```http
MCP-Protocol-Version: 2026-07-28
Mcp-Method: tools/call
Mcp-Name: get_weather
```

A gateway can read them and see the protocol version, method and tool name directly.